**Splitting one tangled file into four parts**

At a sales coaching startup, team lead Amara has inherited a single file that logs in to Zoom, schedules calls, accepts notifications and edits the database. She wants to divide it so that each engineer owns a clear piece.

The component design in "Meeting + Webhooks + OAuth Refresh Orchestration", a guide in the Zoom plugin for Claude, offers four divisions:

- `TokenBroker`: a central access token cache plus a refresh lock.
- `MeetingService`: REST calls, made using the broker.
- `WebhookIngress`: signature validation, URL validation and event enqueue.
- `ProjectionWorker`: applies events to meeting state.

The first two cover outbound traffic, with `MeetingService` getting its token from the broker. The last two cover inbound traffic, where the ingress validates a webhook (a notification sent by Zoom) and queues it, and the worker later updates state. Amara can sort each function in the old file under one of these four names.